At Nuro, the autonomous driving company, Claude Code's auto mode does not run unconstrained. Anthropic's August 7, 2026 article reports that Nuro leans heavily on skills and that its engineers deny the most dangerous commands, such as recursive deletes, outright in their settings. The auto mode classifier, which evaluates each agent action and blocks those that look potentially harmful, makes its judgment calls inside those guardrails.